Telling a network fault from an API error matters for what a Python program shows its user. If the Claude API call failed with a status, the Anthropic Python SDK raises `anthropic.APIStatusError`, and the handler can report `e.status_code` along with `e.message`. If the network failed instead, the useful message asks the user to check their internet connection. A handler written for the status error is a separate clause from the one for this network case, which the SDK names `anthropic.APIConnectionError`.